Daniel, who organizes a youth soccer tournament, asked Claude for a color-coded tracker with working formulas. What appears in the chat looks like a simple table, and he starts writing a complaint that his formatting requests were ignored.

He is looking at the preview. When Claude creates a spreadsheet, the in-chat preview shows only the basic structure. The formulas, color-coding and formatting are in the real spreadsheet file.

Before asking for changes, Daniel should download the file and open it. There he can see the complete output, check that the cells are colored as he requested and inspect the formulas. The opened spreadsheet is also where he can continue editing the tracker, for instance by adding teams as they confirm.